To ask for help with a Model Context Protocol (MCP) problem, gather four things: details about your environment, the steps that reproduce the problem, the configuration files, and excerpts from the logs. Bring them to one of MCP's support channels on GitHub. Discussions take place at https://github.com/modelcontextprotocol/modelcontextprotocol/discussions, and issues are filed at https://github.com/modelcontextprotocol/modelcontextprotocol/issues.